**Good and weak vendor answers about coding agents**

Anthropic's enterprise guide to securing coding agents (November 23, 2026) lists six questions for verifying that a coding agent is enterprise ready, each with a good and a weak answer.

| Question | Good answer | Weak answer |
|---|---|---|
| Does the model refuse when it should? | Refusal trained into weights, with published rates | "Our system prompt instructs the model to decline." |
| Are actions automatically inspected outside the model before they run? | Static analysis of commands, a separate evaluator model, prompt injection probes | "The model is very capable." |
| Is blast radius bounded by the environment? | Kernel-level sandboxing that admins can require and set to fail closed, or an isolated VM for each session; egress allowlisting at the network layer | "The agent is instructed not to leave the working directory." |
| Can policy be locked centrally? | Managed settings with hard-deny rules a local user can't override | Per-developer config files and an honor-system policy doc |
| Is the code the agent writes secure? | Automated security review with a person approving high-risk changes | "The model is trained to write secure code." |
| Can you reconstruct an incident? | Session telemetry export, audit API (Enterprise), named known gaps | "Logs are available on request." |

The guide gives a reason for each question. The model is the first check on a harmful request, and external checks can catch it when it is tricked or using bad judgment. Bounding blast radius, the reach of a failure, limits an incident's severity and therefore its risk. Vulnerabilities can ship unless checks scale with code volume. Reconstruction matters for compliance and for improving security over time.